A consultant named Tomás sets up Claude Code for four clients, each on a different cloud. He has been told that metrics, error reports and `/feedback` reports start out switched off on these providers, and he wants to know what has to be in place for that to hold.

The default-off behavior in Claude Code depends on the provider's environment variable being set to 1. Each provider has its own:

| Provider | Variable that must be 1 |
| - | - |
| Google Cloud's Agent Platform | `CLAUDE_CODE_USE_VERTEX` |
| Amazon Bedrock | `CLAUDE_CODE_USE_BEDROCK` |
| Microsoft Foundry | `CLAUDE_CODE_USE_FOUNDRY` |
| Claude Platform on AWS | `CLAUDE_CODE_USE_ANTHROPIC_AWS` |

For the client on Microsoft Foundry, Tomás confirms `CLAUDE_CODE_USE_FOUNDRY=1`. The two AWS options use different variables, so he checks which service that client has. Session quality surveys and the WebFetch domain safety check stay on regardless, and metrics default to on if a host platform sets `CLAUDE_CODE_PROVIDER_MANAGED_BY_HOST`.